Consider a Ruby app that sets a thinking budget with `budget_tokens` on Opus 4.6 or Sonnet 4.6, where the field is deprecated. Upgrading it to Opus 4.7 or later, Sonnet 5 or later, or Fable / Mythos 5, 5.1 or 5.2 turns those requests into 400 errors, as the Claude API has removed the field there. All of these models, the 4.6 pair included, should use adaptive thinking in place of a budget:

```ruby
thinking: { type: "adaptive" }
```